**Writing an automatic retry queue for Claude batches in Go. Which unsuccessful results are safe to requeue, and which need a human?**

Branch on the result type that the Message Batches API returns. An `anthropic.MessageBatchExpiredResult` means resubmit the request. An `anthropic.MessageBatchErroredResult` holds the API error in `r.Error.Error`, and when its `Type` is `"invalid_request_error"`, the request has to be fixed before it is sent again.

```go
switch r := result.Result.AsAny().(type) {
case anthropic.MessageBatchExpiredResult:
    requeue = append(requeue, result.CustomID)
case anthropic.MessageBatchErroredResult:
    if r.Error.Error.Type == "invalid_request_error" {
        fmt.Printf("[%s] needs fixing: %s\n", result.CustomID, r.Error.Error.Message)
    }
}
```

`requeue` is your own slice of IDs. Log `r.Error.Error.Message` next to the `CustomID`, so that whoever repairs the request sees the error's message. This snippet covers only those two cases, so other error types still need handling of your own.